**Deleting a Message Batch on Claude Platform on AWS**

*We use Claude Platform on AWS. To delete a finished Message Batch, I assume I call api.anthropic.com with a bearer API key?*

The AWS request has its own regional host and is signed with AWS SigV4 using your AWS credentials:

```bash
curl https://aws-external-anthropic.$AWS_REGION.api.aws/v1/messages/batches/$MESSAGE_BATCH_ID \
    -X DELETE \
    -H 'anthropic-version: 2026-10-21' \
    --aws-sigv4 "aws:amz:$AWS_REGION:aws-external-anthropic" \
    --user "$AWS_ACCESS_KEY_ID:$AWS_SECRET_ACCESS_KEY" \
    -H "x-amz-security-token: $AWS_SESSION_TOKEN" \
    -H "anthropic-workspace-id: $ANTHROPIC_AWS_WORKSPACE_ID"
```

Your region appears in both the hostname and the `--aws-sigv4` value. The access key pair goes in `--user`, the session token in `x-amz-security-token`, and the workspace ID in `anthropic-workspace-id`. The batch has to have finished processing, so cancel it first if it is still in progress.